**Q: I'm defining two Managed Agents (beta) from the terminal. One looks things up online, the other never has to. How should their tool settings differ in `ant`?**

Only two `enabled` values change. With the `ant` CLI for the Claude API, web access is set in the `configs` list of the built-in toolset, `agent_toolset_20260401`, through entries named `web_fetch` and `web_search`. The research agent gets both switched on:

```sh
ant beta:agents create \
  --name "Research Agent" \
  --model '{id: claude-opus-5-6}' \
  --tool '{type: agent_toolset_20260401, default_config: {permission_policy: {type: auto}}, configs: [{name: web_fetch, enabled: true}, {name: web_search, enabled: true}]}'
```

For the agent that doesn't need the web, keep the same `--tool` value but write `enabled: false` for both `web_fetch` and `web_search`.